Estimating the remaining work on a ski-resort snow-report writer, a developer budgets a week for screening each resort and recording the outcome. She wants to know whether that week can be cut.

It can, if her company is on the whole-application path of Enterprise Frontier Safeguards (EFS). On this path a single user profile covers the entire application, and two steps drop out: there is no eligibility check to run and no eligibility mark to set.

The path is for Claude Platform, and it applies only when her company answers No to the question about its end users and also holds the key and bucket. The profile may be used only with that key and bucket. Approval still stands between her and launch, because Anthropic has to approve the profile for the whole application.